**We hold the EFS bucket and key ourselves, so can one user profile cover our whole writing assistant? Users prompt Claude freely.**

No, because free prompting with open-ended output makes your offering "promptable". For Enterprise Frontier Safeguards (EFS), a promptable offering where you hold the key and bucket requires each customer to be eligible. You onboard them one by one: check eligibility on your own systems, mark that customer's user profile as eligible, and get Anthropic's approval. A user profile is the API record that distinguishes one customer's requests from others'.

The single application-wide profile belongs to the non-promptable path. Note also that not every approved company can offer EFS for a promptable offering, so ask Anthropic first if you're unsure. EFS for customer traffic is in beta.